**Q: Do I have to `unset ANTHROPIC_AUTH_TOKEN` before using a named profile with `ant`?**

With the latest version of `ant`, the Claude API's CLI, you don't. The global `--profile` flag selects a named profile for that one command, and it takes precedence over both `ANTHROPIC_AUTH_TOKEN` and `ANTHROPIC_API_KEY`. The variables can stay exported:

```bash
ant models list --profile staging
```

In this example, `staging` stands for a profile name of your own. The version condition matters: this precedence is stated for the latest `ant`, so if the environment variables appear to be winning, confirm that your installation is current. Because the flag applies per command, add it to each invocation that should use that profile.